An ERP administrator who manages NetSuite is told that the crypto team's ledger lacks a fee account and a clearing account, and he asks who adds them. Under the tres-erp-rule-suggestions skill in the TRES Finance plugin, the user does. Claude lists the missing accounts with a recommended type for each and asks the user to create them manually in the ERP, NetSuite being the skill's example. The user then refreshes the chart of accounts in Tres, and Claude re-fetches it over MCP with the `integrationAccount` query from Step 1:

```graphql
query {
  integrationAccount(isDeleted: false, limit: 500) {
    totalCount
    results { name value type }
  }
}
```

The re-fetch picks up the new accounts, and rule design begins only once the chart has every needed account.